During a weekend drill at a freight-brokerage firm, the emergency script meant to halt a quoting agent is rejected, and the agent carries on. The script runs on a monitoring machine that nobody included when the firm restricted Claude API access to approved addresses.

With IP allowlisting (beta) on, people and scripts at unlisted addresses cannot interrupt a Claude Managed Agents (beta) session, so the session keeps running. The monitoring machine's public address belongs on the list.

Two other groups are easy to overlook:

- **Servers that send tool results or approvals.** Without them, sessions waiting for those messages remain paused.
- **Self-hosted sandbox workers and the sandboxes they launch.** Without them, sessions can sit in the queue or stop making progress.

An organization admin should add all of these addresses. For Managed Agents, the allowlist works only on the first-party Claude API.